**Q: We scrub script output in Claude Code's Code Mode with a UserPromptSubmit hook. It's a managed hook, so it still runs on that output, right?**

No. Claude Code 2.1.328 (November 19, 2026) changed Code Mode, where tool calls are made from scripts, to no longer run UserPromptSubmit hooks on scripts' output. Managed hooks were explicitly included in the change, so being managed does not exempt yours.

To redact a script's output on 2.1.328 or later, use a PostToolUse hook with `updatedToolOutput`. Move the scrubbing logic from your UserPromptSubmit hook to that PostToolUse hook, because the old one no longer runs on what scripts produce.